**Q: I remember Seedance only doing 5 or 10 second clips. Is that still the limit when I generate through QuickDesign?**

That limit belongs to legacy Seedance 1.x, which accepts only 5 or 10 seconds. According to the QuickDesign skill (quickdesign plugin, anthropics/claude-plugins-community), Seedance 2.0 accepts every integer duration from 4 through 15 seconds: `4, 5, 6, 7, 8, 9, 10, 11, 12, 13, 14, 15`. You can also pass `"auto"` to let the model pick. The lower bound is 4 seconds, not 1. There is no need to round up to "standard" values of 5, 10 or 15, and the skill tells Claude to pick the tightest fit and to always use Seedance 2.0.